Warning is level 2 of the four enforcement levels in the Code of Conduct of anthropics/claude-code-playground. It applies to a violation through a single incident or a series of actions. The person receives a warning with consequences for continued behavior and must have no interaction with the people involved for a specified period of time, including unsolicited interaction with those enforcing the Code of Conduct. The restriction covers community spaces as well as external channels like social media. Violating these terms may lead to a temporary or permanent ban.